# Help desk log: four tickets after Claude Desktop v19.28495.1

These sample tickets come from a third-party (3P) deployment that installed the 2026-12-15 release.

**Ticket 1: "Claude pushed files to GitHub with no prompt."**
Cause: `toolPolicy`, the setting that governs individual connector tools, named `push_files` as `allow`. The release made the built-in GitHub connector stop asking in that case for `push_files`, `merge_pull_request`, `create_or_update_file`, `delete_file`, `delete_repository`, `actions_run_trigger`, and `pull_request_review_write`. Keeping the question required setting the tool to `ask` before the update.

**Ticket 2: "The built-in browser visited a new site and didn't check with me."**
Cause: expected behavior in Auto. Claude now opens most new sites there directly and reserves its question for banks and high-risk sites. We noted that Claude in Chrome changed too where the claude.ai Admin Console manages Claude Desktop: tasks in Auto use most sites without asking, with Auto's safety check judging Claude's actions.

**Ticket 3: "Our IP allowlist only has IPv4 ranges."**
Cause: sessions began trying IPv6 and IPv4 addresses in turn, the Happy Eyeballs method of RFC 8305, and IPv6 usually goes first. This was a general change, not limited to 3P. Resolution: the network team added both the IPv4 and the IPv6 ranges.

**Ticket 4: "Messages to newer models fail at the gateway."**
Cause: the gateway refused `per-turn-control-2026-07-01`, a beta value that Claude Code started sending with newer models. Resolution: `toolSearchEnabled` was set to `false`, which omits the value. The requester accepted that this also disables tool search.